**Telling a deliberate refusal from a stray dismissal**

A user who clicks away from a form, or hits escape, may not have meant to refuse anything, whereas a user who explicitly says no did so on purpose. An MCP server that requests input through elicitation can see which happened, because the possibly accidental case arrives as `cancel` and the intentional one as `decline`. Where the distinction matters, Anthropic's `build-mcp-server` skill advises handling those two actions separately.